After adding many pages of rules to his agent's instructions, Chidi sees his Python script crash on a Linux server with `Argument list too long`. He starts checking his network connection, suspecting that the API rejected the request.

No request was sent. The Python Claude Agent SDK passes a string `system_prompt` as a single command-line argument to the CLI subprocess that it starts. When the prompt exceeds the OS argument-length limit, the failure happens at process spawn, before any API request. `Argument list too long` is the Linux form of that error.

The fix is to save the prompt in a file and use the `SystemPromptFile` form instead of a string:

```python
from claude_agent_sdk import ClaudeAgentOptions

options = ClaudeAgentOptions(
    system_prompt={"type": "file", "path": "agent-rules.md"},
)
```